# Giving Claude a role or goal in a batch request

Context and instructions for Claude, such as a role to take or a goal to pursue, are delivered through a system prompt. In the Claude Message Batches API (`POST /v1/messages/batches`), each request can include its own, written as one string or as an array of `TextBlockParam` text blocks. It sits at the top level of the request's `params`, beside `messages`, in the optional parameter named `system`.